The BoldTrail plugin for Claude is limited in scope by the account of the person who signs in. It only recognizes the contacts, offices and records associated with that user's BoldTrail account and role. Every action it takes, such as adding a note, completing a task or emailing a contact, is performed as that signed-in user.